**Importing from a downloaded file when sign-in isn't available**

Exporting from claude.ai and choosing the downloaded file in the import wizard is the fallback for certain users of Claude Desktop on third-party (3P) who can't use **Sign in to claude.ai**. It comes with two limits: only some of the affected organizations are able to export, and the file option is disabled whenever `allowedOrganizationUuids`, the administrator's list of permitted claude.ai organizations, is set under `claudeAiImport`. The users in this situation are members of claude.ai organizations that use customer-managed encryption keys.